A security review of an Agent Skill covers the files as they stood when reviewed, so an organization needs to confirm that the same content is what gets deployed and to know where it came from. For the content, take a checksum of the reviewed Skill and check it again when deploying. For provenance, sign the commits in the repository that holds the Skills. The two measures together are called integrity verification.